**How to register a Google Cloud KMS key with the Claude API (beta)**

These steps create an external key config, the organization-owned record that points to a CMEK (customer-managed encryption key), for a key held in Google Cloud KMS. They use the beta Create External Key endpoint, `POST /v1/organizations/external_keys`.

1. Find the full resource name of the Cloud KMS key. The Google Cloud form of `provider_config` has two fields: `type`, which is `"gcp"`, and `key_name`, which holds that full resource name.
2. Choose a `display_name` if you want a human-friendly label. It must be 1 to 255 characters long. When you leave it out, the returned key shows `display_name` as null.
3. Decide whether to send `geo`. This optional parameter is the data residency geo, and it selects the region in which the key is used. The only supported value is `us`.
4. Send the request. The `anthropic-version` header is optional.

```bash
curl https://api.anthropic.com/v1/organizations/external_keys \
    -H 'Content-Type: application/json' \
    -H 'anthropic-version: 2026-10-21' \
    -H "Authorization: Bearer $ANTHROPIC_API_KEY" \
    -d '{
          "provider_config": {
            "type": "gcp",
            "key_name": "<full resource name of the Cloud KMS key>"
          },
          "display_name": "prod-us-key",
          "geo": "us"
        }'
```

This request has no `user_profile_id`, which is correct only for your organization's own key. If the key belongs to one of your customers, include the ID of that customer's user profile now, because a profile cannot be added to the key afterward.